**Q: Walk me through it: a CLI-bump commit lands on `main` in claude-agent-sdk-python. What runs next, and how does the new SDK version number get picked?**

First the `Test` workflow runs on that push. If it completes successfully, `auto-release.yml` fires via `workflow_run`. That workflow makes two checks: that the trigger commit message has the form `chore: bump bundled CLI version to X.Y.Z`, and that `_cli_version.py`, which holds the bundled CLI version, changed. It then reads the current version of the Claude Agent SDK for Python from `_version.py` and increments the patch number, for example from `0.1.24` to `0.1.25`. Finally it calls `build-and-publish.yml`, which builds, publishes, pushes, tags and creates a GitHub Release.